Older Claude Code settings files removed the commit trailer and the pull request attribution text together with one line, `"includeCoAuthoredBy": false`. The line still works, provided `attribution.commit` and `attribution.pr` are both unset. For anything new, configure `attribution`, which replaced the Boolean in v2.0.62 and left it deprecated. The default for `includeCoAuthoredBy` is `true`, the same as unset, and user, project, local, and managed settings can all contain it.